Before letting her staff use an AI tool at month-end, a controller at a regional hospital supplier wants to know the order in which it works. Does it check its numbers, and at what point? She needs to describe the process to her team.

The journal-entry skill in Anthropic's finance plugin lays out a five-step workflow. First, it gathers source data such as the trial balance and subledger detail. Second, it calculates the entry according to its type, for example an accounts payable accrual or depreciation. Third, it generates the journal entry in a standard table format. Fourth, it runs a review checklist before finalizing, which includes confirming that debits equal credits. Fifth, it provides the output, including the formatted entry, supporting calculations and posting instructions. The checking thus comes after the entry is drafted and before delivery, and qualified financial professionals should still review each entry before posting.